A business student writing a case study keeps meeting the name of a company whose card reader sits in her local café and whose money app her roommate uses. She wants to know how the two are connected and who handles AI there.

Both products belong to Block, which builds tools that help businesses and individuals participate in the economy. Square is its product for sellers, and Cash App is its product for consumers. As of Anthropic's interview with him dated October 8, 2026, Bradley Axen led AI capabilities at Block, with the title Head of AI Capabilities. His team has two kinds of work. It builds end-to-end AI products, one of which is Buzz, an open-source workspace for human-agent teams. It also partners with the Square and Cash App teams to build customer-facing AI features.